Cleanup after replacing a setup-created certificate authority (CA) on a Claude Enterprise MCP tunnel waits for a passing tool-call test. Until then, hold on to the token that you gave to setup. Once the test succeeds, Helm installs should have any `tunnel-setup` Secret deleted. On both Helm and Docker Compose, every token obtained for the replacement gets revoked by an Owner, skipping those revoked earlier. The Owner does this in the **Setup tokens** section of the tunnel's page in claude.ai.